When an editor offers two import candidates for the request class in a Java project on the Claude API, the deciding evidence is the line that sends the request. If that line contains `.beta()`, as in `client.beta().messages()`, the Java SDK expects types from `com.anthropic.models.beta.messages`. If it reads `client.messages()`, the types come from `com.anthropic.models.messages`. Two candidates appear because both packages declare a class called `MessageCreateParams`, so accept the suggestion whose package matches the client path being called.